Claude Duet, Anthropic's proactive agent, is a research preview that runs on a waitlist. The waitlist is for subscribers to Claude Pro and Claude Max who are in the US. Anthropic says that Team and Enterprise plans are not included yet, so access during the preview depends on both the plan and the country.